# Timeline of an RTMS Bot Connection in the Zoom Plugin

The Zoom plugin (`partner-built/zoom-plugin` in the GitHub repository `anthropics/knowledge-work-plugins`) includes an example bot for RTMS, Zoom's Real-Time Media Streams. An RTMS bot is a read-only service that receives meeting media over WebSockets without appearing in the participant list. After the `meeting.rtms_started` webhook has delivered the connection details, the example's JavaScript proceeds through three numbered steps. It uses the `ws` package, loaded with `const WebSocket = require('ws')`.

**Step 3: the signaling WebSocket.** The bot opens the signaling socket first. The moment that socket emits `open`, the bot sends a handshake carrying the current time and an HMAC signature:

```javascript
ws.send(JSON.stringify({
    type: 'handshake',
    timestamp,
    signature
}));
```

An open socket is not yet a usable connection. The bot waits for a message whose `type` is `'handshake_response'` and treats signaling as established only if its `status` is `'success'`. With any other status, the bot closes the socket and rejects the attempt with `Handshake failed:` followed by `msg.error`.

**Step 4: the media WebSocket.** Next comes the media socket, over which the bot asks for all five available streams in one JSON message:

```javascript
mediaWs.send(JSON.stringify({
    type: 'subscribe',
    streams: ['audio', 'video', 'transcription', 'share', 'chat']
}));
```

**Step 5: keep-alive management.** The function `setupKeepAlive(ws)` then starts pinging. Every `config.keepalive_interval_ms` it calls `ws.ping()`, provided that `ws.readyState === WebSocket.OPEN`, and it skips the ping otherwise. Each `pong` event that comes back refreshes a variable named `lastPongReceived`:

```javascript
ws.on('pong', () => {
    lastPongReceived = Date.now();
    console.log('[KEEPALIVE] Pong received');
});
```